Failing CI (continuous integration) checks, merge conflicts, and review comments can all hold up a pull request. Anthropic's Claude Ship includes an agent that acts on each of these, whether the comments come from teammates, from other review tools, or from Claude Ship's own Code Review. Approving and merging are outside its role by design; its job is keeping the pull request green. This agent, in beta since November 23, 2026, is PR Steward.